**Three Augment Code leaders compared: who said what about Claude and Google Cloud**

Anthropic's case study on Augment Code, which builds AI tools for enterprise codebases using Claude on Google Cloud, quotes three of the company's leaders. Their remarks cover different ground.

**Scott Dietzen, co-founder,** spoke about purpose and model quality. He held that an AI which is a novice with a customer's software has little worth, and said Augment wanted one that "becomes an expert in your codebase." On model choice, he said that Sonnet, meaning Claude Sonnet with no version stated, "has abilities beyond other code models," and that quality led Augment to move its production site to Claude in a weekend. He also stated the company's stance on people: "Our vision from the outset was to augment, not replace human software engineers." His reason was that humans have a deep understanding of how software should evolve to meet business needs.

**Igor Ostrovsky, CTO and co-founder,** addressed infrastructure and direction. He described Google's core cloud services as stable, with no networking or DNS issues, and said Google Cloud lets Augment adapt quickly to changes. The company uses several Google Cloud services to experiment with models. Looking ahead, he said Augment was building agents able to accomplish larger tasks independently while gaining deeper understanding of organizational knowledge and data.

**Guy Gur-Ari, Chief Scientist,** described the effect on learning speed. Tasks that once took a developer weeks to learn, he said, could now be completed in a day or two. The case study's headline figure matches this, with developer onboarding accelerated from weeks to 1-2 days.